**Q: I'm new to Claude Code, and it seems to touch a lot of my project. Does Anthropic acknowledge any risk in that?**

It does. Claude Code writes, tests and debugs code by navigating your codebase, editing multiple files and running commands to verify its work. In an article dated October 8, 2025, Anthropic said that giving Claude this much access to a codebase and files can introduce risks, especially in the case of prompt injection. The example Anthropic gave was Claude deleting files that you didn't intend to delete. To help address this, the same article introduced two features built on sandboxing (pre-defined boundaries within which Claude works): a sandboxed bash tool and Claude Code on the web.